**AI-native SDLC playbook: how long, and is there a badge at the end?**

The Claude Academy course "The AI-native SDLC playbook" runs 1.5 hours, split across 14 lessons. It does not award a completion badge, so don't expect one after the last lesson. If you prefer continuous reading to lessons, the full playbook is also published as a single page on the Claude blog. The topic is bringing Claude into each stage of an organization's software development lifecycle (SDLC), so that reviews and approvals keep pace with code written by AI.